**`claude auto-mode config`**

Run this command in a terminal on a device that has the Claude Code CLI to check that the CLI reads the `autoMode` entries you deployed in Claude Code managed settings:

```bash
claude auto-mode config
```

It lists your entries among the built-in Auto mode classifier rules, along with any from the user's `~/.claude/settings.json`. It doesn't list the entries that Claude Desktop on 3P adds to tasks and local Code sessions.